Oliver maintains a mobile app whose repository is on GitHub. His Claude Code sessions push branches through a gateway in the office network, and he assumes that each push goes from the gateway straight to GitHub, the way calls to other services do.

That assumption fails for sessions that use Anthropic-managed git. In those sessions, the self-hosted Agent Proxy relays GitHub traffic to Anthropic, and from there it goes on to GitHub. The relayed traffic is sent whole: its headers, cookies, query string, and body all travel, less the headers that the proxy removes. Anthropic also receives GitHub's response.

This is an exception to the usual handling of bodies, which today pass directly between the proxy and the host. Oliver's sessions use Anthropic-managed git, so he redraws the path as proxy, then Anthropic, then GitHub.